Platform support for Claude's web search tool is stable in five places: the Claude API, Claude Platform on AWS, Claude Models on Google Cloud (Anthropic managed), Claude Models on Google Cloud (Google managed) and Microsoft Foundry. The Google managed offering has only the basic version, `web_search_20250305`, without dynamic filtering (filtering of results by code). Microsoft Foundry is listed with that same limit, although Foundry deployments hosted on Anthropic do support dynamic filtering.